**Claude Tag: giving Claude a job, and turning it on**

Channel instructions, the rules a person writes for a Claude Tag channel, are the place to give Claude a job. Doing so addresses the case where Claude answers things it should leave alone, which likely means it lacks clarity on its role in that channel. Instructions are not the fix for the opposite symptom. If Claude doesn't respond in a channel, it is likely not turned on there, and whoever manages Claude Tag should be asked to turn it on.